**Worked example: an immersive Zoom App from setup to submission**

Suppose a developer wants a Zoom App that labels participants by name during a meeting, and follows the in-meeting apps guide of the partner-built Zoom plugin in anthropics/knowledge-work-plugins.

She begins with configuration. The guide lists four environment variables: `ZOOM_APP_CLIENT_ID`, `ZOOM_APP_CLIENT_SECRET`, `ZOOM_APP_REDIRECT_URI` and `SESSION_SECRET`. For the redirect URI she takes her server URL and adds `/auth`; for the session secret she generates a random string, whose job is cookie signing.

In the frontend she uses the Layers API, which the guide uses for immersive experiences. The SDK is imported from `@zoom/appssdk` and configured with both rendering capabilities before Layers mode is started:

```javascript
import zoomSdk from '@zoom/appssdk';

await zoomSdk.config({
  capabilities: ['runRenderingContext', 'clearRenderingContext']
});

await zoomSdk.runRenderingContext({
  view: 'immersive'
});
```

Labels go on the video layer through a canvas context obtained with `canvas.getContext('2d')`: `fillRect` draws the background box and `fillText` writes `participant.name`. She could overlay confetti, borders or icons on the video the same way. To end Layers mode, the app calls `await zoomSdk.clearRenderingContext()`.

Before release she works through the guide's App Publishing Checklist. On the security side that means OWASP security headers on all responses, enforced HTTPS with a valid SSL certificate, PKCE OAuth and a configured domain allowlist. She also adds error handling for all SDK calls and a browser preview fallback UI, tests on multiple screen sizes, and then completes the closing item by submitting to the Zoom Marketplace.